**Building a Java MCP server manually or with Spring AI**

A Java developer who wants to create a sync or async Model Context Protocol (MCP) server manually should turn to the MCP Java SDK server documentation, found at https://java.sdk.modelcontextprotocol.io/. Someone who would rather let a framework handle the wiring can follow the Java weather quickstart, a demo in which auto-configuration registers the tools with the server. That second route relies on Spring AI MCP auto-configuration and boot starters, specifically the Spring AI MCP Server Boot Starter, which has its own reference documentation from Spring.